**Q: We'd like the commands Claude Code runs to be fenced in, with access only to domains we approve. Is that something permission rules handle, or is there a separate feature?**

The feature is sandboxing: OS-level filesystem and network isolation with domain allowlists. Administrators turn it on in Claude Code managed settings with `sandbox.enabled` and list the approved domains in `sandbox.network.allowedDomains`.

Permission rules work at a different layer. Denying WebFetch blocks Claude's fetch tool, yet if Bash is allowed, `curl` and `wget` can still reach any URL. Bash sandboxing can limit which hosts those commands reach. Keep in mind that Bash sandboxing isn't a security boundary.